**Where should I tell the agent to save its finished work so that my app can pick it up? This is Claude Managed Agents, and I've never pulled anything out of a sandbox before.**

Have the agent write to `/mnt/session/outputs/`. In Claude Managed Agents (beta), whatever lands in that sandbox directory becomes available through the Files API, scoped to the session that produced it. Your app lists the session's files and downloads the ones it needs.

Allow for a small lag. A file appears in the list shortly after the agent finishes writing it, and sometimes that is a few seconds after the session has gone idle. To list by session, call `GET /v1/files` with the `scope_id` filter set to the session ID, and send the `managed-agents-2026-04-01` beta header, which that filter requires.